A city-council tracker summarizes meeting reports for residents. Spot checks show sentences copied from the reports with no quotation marks, and the developer has started writing a string matcher to catch them.

When summarizing documents, Claude Fable 5.1 is more likely than Claude Fable 5 to reproduce source passages without marking them as quotations. The prompt-level fix is one complete example of a correct response in the system prompt, with three parts: the request, the response, and an explanation of why it is correct.

```text
<example>
<user>summarize the report on the Elm Street bike lane</user>
<response>
The council approved the lane after a long debate over parking. One member called the plan "overdue by a decade."
</response>
<rationale>CORRECT: The report is conveyed in the assistant's own indirect speech. One short phrase is marked as a quotation; every other claim is reworded.</rationale>
</example>
```

The developer should fill it with a realistic request from the tracker.